**New to this: I'd like to strip some old thinking blocks out of my tool-calling conversation. Does that affect caching?**

It does, and more so when Claude uses interleaved thinking, which is reasoning between tool calls. Without it, Claude thinks once at the start of its turn. With it, Claude can think again after each result, so more thinking blocks sit between the tool results in the conversation. Dropping or clearing one of those blocks invalidates more of the cache.

Interleaved thinking is on by default in the Messages API as part of adaptive thinking, so this applies even if you never turned it on yourself. When you return the next tool result in a loop, send Claude's previous response back whole, with its thinking blocks.